Greeting-card verses are the whole business of one small shop, which generates them with a Claude 4.7 or later model. Before upgrading to Claude API version `2026-10-21`, the owner asks the developer whether the verses will turn stiffer or wilder once the randomness settings are deleted from the requests.

For this shop, sampling stays the same. `2026-10-21` removes `temperature`, `top_p`, and `top_k` from the Messages API, and a request then samples with those parameters' defaults, including a `temperature` of 1.0. A `2023-06-01` request that omitted them got the same defaults. Claude 4.7 and later models already accept only the default values, so they sample as they did before.

The answer would differ for a model that accepts other values, such as Claude Sonnet 4.6, if its requests had relied on a non-default setting.